A public library's catalog blurb generator has run untouched on an old server with Python 3.9 and a 0.x release of the `anthropic` package. A volunteer plans to bring everything up to date on Saturday and wants to know what to check first.

Two things matter. First, the Anthropic Python SDK requires Python 3.10 or later, so the server's interpreter has to be upgraded, since 3.9 is below that minimum. Second, moving from a 0.x release to v1 involves breaking changes, which means existing code may need edits. Those changes are listed in the v1 migration guide in the `anthropics/anthropic-sdk-python` GitHub repository:

https://github.com/anthropics/anthropic-sdk-python/blob/main/MIGRATION.md

The volunteer can compare that list with the generator's calls to Claude before switching versions.